For a scheduled dead-code sweep, the developer of a ticket-resale marketplace is about to paste the repository address and tool credentials into the prompt text. He assumes a scheduled job has no other place for them.

It does. CreateDeployment in Claude Managed Agents (beta), which sets up scheduled sessions, supports the optional session config in the same way as CreateSession. That includes `resources`, `vault_ids` (vault credentials for MCP auth and environment variables) and `budget`. The body can also carry `name` and `async_tools`.

```json
{
  "name": "Dead-code sweep",
  "agent": "agent_abc123",
  "environment_id": "env_abc123",
  "async_tools": { "type": "enabled" },
  "resources": [
    { "type": "github_repository", "url": "https://github.com/owner/repo", "authorization_token": "ghp_..." }
  ],
  "vault_ids": ["vlt_abc123"],
  "budget": { "type": "limit", "max_list_cost": { "amount": "500", "currency": "USD" } },
  "initial_events": [
    { "type": "user.message", "content": [{ "type": "text", "text": "Find unused code." }] }
  ],
  "schedule": { "type": "cron", "expression": "0 20 * * 5", "timezone": "America/New_York" }
}
```

The budget amount is in cents, so `"500"` means $5.